**A comma-separated list that works for some events and not others**

Ravi, a DevOps engineer, writes filters such as `Edit, Write` for his Claude Code automation. He copied that comma style into a script meant for two error types, and it never fired.

His script is a hook on the `StopFailure` event, and its filter is the `matcher`. `StopFailure` and `FileChanged` accept a narrower exact-match set than other Claude Code hook events: letters, digits, `_`, and `|` only. A hyphen, space, or comma keeps the matcher on the regular-expression path, and `|` is the only separator for alternatives. Ravi's fix is `rate_limit|server_error`. Every other event with matcher support takes either `|` or `,`.

When he later reacts to changes in environment files, he uses `FileChanged` with the matcher `.envrc|.env`. That matcher gives literal filenames to watch, and `FileChanged` doesn't follow the normal matcher rules when building its watch list.